**Illustrative incident review: a PHP tool that saved a shortened document**

*Setup.* In this invented scenario, a PHP service calls the Claude API with streaming and defines a `write_file` tool through `BetaRunnableTool`, the Tool Runner (beta) class that wraps a run closure around a hand-written JSON schema. To remove the long silent gap before large inputs appeared, the team switched on eager input streaming. The PHP, Go, Java, Ruby and C# SDKs expose it as a field on the tool param type, spelled `'eagerInputStreaming' => true`, `EagerInputStreaming`, `.eagerInputStreaming(true)` or `eager_input_streaming:` according to the language. A Ruby `BaseTool` uses `tool_options eager_input_streaming: true`.

*Symptom.* The closure ran on input that did not match the schema and wrote a bad file.

*Cause.* Eager mode stops the API from buffering a parameter, so the API neither validates nor coerces it. (A `strict: true` tool on Claude Opus 5.6 or Claude Sonnet 5.6 is still checked; this tool was not strict.) `BetaRunnableTool` then passes `run` whatever was parsed, as TypeScript's `betaTool()` also does. The team had assumed the behavior of TypeScript `betaZodTool` and of Python `@beta_tool` on a function with typed parameters, both of which check the schema and never call `run` on failing input.

*What was not the cause.* The option did not produce the malformed parameter. With buffering on, the server would have delivered it as one string value.

*Fix.* The closure now validates its input against the schema before doing any work. The alternative was to leave `eager_input_streaming` off for that tool.